**I've sold on Etsy for years, and the fees I care about go beyond listing and transaction. Does the fee calculator in Claude's Product Pricing for Etsy plugin cover payment processing and regulatory fees too? I believe it does.**

It does. The `calculate-etsy-fees` skill in the Product Pricing for Etsy plugin calculates all Etsy fees and the profit for an order, and its marketplace description names five fee types: listing, transaction, payment processing, regulatory and Offsite Ads. The calculation is done by country. The description says the skill is meant for cases such as a seller asking what Etsy takes or how much they keep from an order.